Authenticating to the Claude API from C# involves a choice among three properties once the project is on `Anthropic` v13 and API version `2026-10-21`. Because keys and tokens now share the `Authorization` header, the client has a single credential, unlike v12, which sent both when it had both. An API key belongs in `ApiKey`, an authentication token in `AuthToken`, and the remaining option is `ClientOptions.Credentials`.

```csharp
AnthropicClient client = new() { ApiKey = apiKey };
```